**Security wants `closed` egress for self-hosted Claude Managed Agents. We're on AKS with the `azure` network policy engine. Will that work?**

No. On Azure Kubernetes Service, the `closed` and `gateway` egress modes need the `cilium` engine, LocalDNS (a per-node DNS proxy) turned off, and extra setup described in the release archive's documentation. With `azure` or `calico`, keep `egress.mode: publicInternet`.

Whichever mode you choose, AKS needs a node pool with Pod Sandboxing, labeled `cma.anthropic.com/sandbox-node=true` and tainted `cma.anthropic.com/sandbox-node=true:NoSchedule`. Name your engine (`cilium`, `calico`, or `azure`) in `aks.networkPolicy` in `cma-values.yaml`:

```yaml
platform: aks
aks:
  networkPolicy: azure
egress:
  mode: publicInternet
```

Test the chart on your cluster before agents do real work on it.